An engineering lead at a health insurer wants her team to use Claude Fable 5 in Claude Code, but the model isn't available to them. Their Claude Enterprise organization has the HIPAA configuration applied and also has zero data retention (ZDR) for Claude Code.

Claude Fable 5 is a Covered Model, one of the models that need 30-day data retention. With the HIPAA configuration applied, Covered Models are available in Claude Code (local mode) and Cowork (local mode), the sessions that run on a member's own computer, and the Business Associate Agreement (BAA) covers them, so members can process protected health information with them. The exception explains her problem: Covered Models aren't available in Claude Code while the organization has ZDR for Claude Code, unless Anthropic has expressly authorized it for that organization. Her team needs either that authorization or an organization without ZDR for Claude Code.